Olu leads a small platform team and is writing guidelines for engineers who contribute hooks to the team's Claude Code plugin. He wants a short list of habits to put at the top.

The README for the plugin-dev toolkit's hook-development scripts, in anthropics/claude-plugins-official, offers five tips he can adopt. Hooks should always be tested before deploying, to avoid breaking user workflows. Verbose mode, the `-v` flag of `test-hook.sh`, helps debug hook behavior. The output of `hook-linter.sh` should be checked for security and best-practice issues. `hooks.json` should be validated after any change, which is the job of `validate-hook-schema.sh`. Finally, one test input isn't the whole picture: the README recommends different inputs for safe operations, dangerous operations and edge cases.

Olu includes a verbose test command in the guidelines:

```bash
./test-hook.sh -v my-plugin/scripts/my-hook.sh test-input.json
```